The genomics platform MCP server, written as `~~genomics platform` in the `start` skill of Anthropic's bio-research plugin, gives access to cloud analysis data and workflows. It is optional and is installed separately from the plugin as a binary file. To install it, download `txg-node.mcpb` from https://github.com/10XGenomics/txg-mcp/releases.